Late on a Friday, a graduate student named Lukas is stuck. The AI assistant he added to his lab's code repository misbehaves in a way that none of the common questions and answers describe, and he does not know where to look next.

The FAQ of the Claude Code GitHub Action ends with a "Getting Help" note for problems it does not cover, and it names two places. The first is the GitHub Issues of the anthropics/claude-code-action repository, at https://github.com/anthropics/claude-code-action/issues. The second is the repository's example workflows, linked at https://github.com/anthropics/claude-code-action#examples.

Lukas follows that order. He checks the GitHub Issues for his problem, then reviews the example workflows alongside his own file. The FAQ's troubleshooting advice is useful to him as well: the GitHub Action log for Claude's run contains the full execution trace.